**Why a scheduling message says "9am Eastern"**

When a marketing team asks @Claude in Slack for a recurring post, the time in the message should come with a timezone, as in this request for a weekly metrics digest:

```text
@Claude every Monday at 9am Eastern, post last week's campaign metrics as a chart: signups by campaign, week-over-week change, and a two-line note on anything unusual.
```

The reason for writing "Eastern" is that scheduled work in Claude Tag runs on UTC. Anyone setting up a recurring report with Claude Tag should state the zone in the same message as the day and hour.